A company sells two products, a helpdesk assistant and a meeting-notes tool, each registered as its own OAuth app. To save effort, an engineer plans to reuse the helpdesk's back-end account as the billing identity for the notes tool.

That plan doesn't fit Linked billing, the beta feature in which customers pay for Claude API usage through their own Claude organization. Every app needs its own operator service account, the non-human account that bills the app's linked customers, and it must not already operate another app.

With the Admin role, the engineer does the following:

1. Create a service account for the notes tool, along with its federation rule, which lets the back end call the Claude API as that account.
2. Open the app's **Client authentication** tab in the Claude Console.
3. Under **Operator service account**, select the account and click **Save**.